**Why some MCP calls show no approval prompt**

During a task, a chat, or a scheduled task in the Claude tab, Claude may call an MCP tool and never ask the user, even though no administrator allowed that tool. Three conditions explain it. The server belongs to a recognized set from Microsoft 365, Google, and certain other vendors; the server labels the tool read-only; and `toolPolicy` holds no entry for it. Claude Desktop on 3P, starting at version 20.3155.0, treats tools that meet all three as read-only tools that run without a prompt.